# Decision guide: function tool, browser toolset or computer toolset in the Anthropic Python SDK

The Anthropic Python SDK gives Claude three ways to act that this guide compares. The choice depends on what Claude needs to operate, and it also decides how much an error report can contain.

**Claude needs to drive a real browser.** Use the browser toolset. You adopt it by writing a subclass of `BetaAbstractBrowserToolset20260801`, or of its async twin for asynchronous code. It has its own options, policies and result types.

**Claude needs to drive a desktop.** Use the computer toolset, which you set up by subclassing `BetaAbstractComputerToolset20260801` or the async counterpart of that class. Besides its options and result types, it involves coordinate scaling and an image-size limit.

**Claude needs to call a piece of your Python logic.** Decorate a function with `@beta_tool`, or with `@beta_async_tool` on an `async def` function when you use the async client. The decorator builds the tool's JSON schema from the arguments and docstring.

## What each choice means for errors

A tool tells the model that something failed by raising `ToolError`:

```python
from anthropic.lib.tools import ToolError
```

This class differs from an ordinary exception in that it accepts content blocks, the typed dictionaries such as `text` and `image`. A function tool can therefore attach an image or other structured content to its error response. The two toolsets are the exception: from a browser or computer toolset, only the text blocks of a `ToolError` go to the model, so the explanation has to be complete in words.

## What to settle before the run

A tool runner created with `client.beta.messages.tool_runner()` keeps the runnable toolsets it started with. The `runner.add_tools()` and `runner.remove_tools()` methods of the `inline-tools-2026-09-15` beta cannot add or remove a browser or computer toolset.